Wen built a review helper for her game studio's Claude Code plugin. Colleagues ask for exactly that kind of help every day, yet the helper never starts.

The plugin-dev agent triggering guide in anthropics/claude-plugins-official treats this as an agent not triggering and lists three checks. First, does the prose in `description:`, the frontmatter field the harness uses to decide when to dispatch, name the right trigger scenarios? Second, do the scenarios in the agent body cover the phrasings that users actually use? Third, is a more-specific competing agent winning the routing decision?

The guide's fix has two parts: add or expand scenarios in the body, and tighten the prose summary in `description:`. Wen compares her colleagues' real requests with her scenarios, looks at the other agents that might claim those requests, and edits both places.